**`input_schema` constraints in the MCP Ruby SDK**

`input_schema` declares the arguments of a tool in the Ruby SDK for the Model Context Protocol (MCP), and it can include constraints such as `minimum: -90`. These constraints do two things. They become part of the schema that MCP clients see, and the SDK enforces them, rejecting a call that breaks them before the tool's code runs. The weather tutorial's `get_alerts` tool limits its state code to exactly two characters:

```ruby
input_schema(
  properties: {
    state: {
      type: "string",
      minLength: 2,
      maxLength: 2,
      description: "Two-letter US state code (e.g. CA, NY)"
    }
  },
  required: ["state"]
)
```